**Q: New to Claude Code here. I opened my laptop, launched it before my VPN was up, and got "Couldn't verify your organization's policy for remote control". Am I blocked?**

Not necessarily. Remote Control lets you continue a local Claude Code session from claude.ai/code or the Claude mobile app. This message means Claude Code couldn't fetch your organization's policy and has no saved copy on this machine to use instead. It keeps Remote Control off until it can confirm that your organization allows it.

Launching before a VPN connects is one of the usual triggers. The others are starting Claude Code offline and a proxy interfering with the request. On a slow connection, the message can also appear while the first request for the policy is still in flight.